**Pull request: a local launcher for Claude Managed Agents sessions (TypeScript SDK)**

This change adds a script that starts a Managed Agents session and prints a link to it in the Anthropic Console.

*Order of calls.* An agent is the reusable, versioned object that holds `name`, `model`, `system` and `tools`. A session is a running instance of that agent inside an environment, which is the template for the container where tools execute. Because a session only references an agent by ID, the script creates the agent first.

```ts
const agent = await client.beta.agents.create({
  name: "Changelog Drafter",
  model: "claude-opus-5-6",
  system: "You draft changelog entries from commit history.",
});

const session = await client.beta.sessions.create({
  agent: agent.id,
  environment_id: environmentId,
});

console.log(
  `https://platform.claude.com/workspaces/${workspace}/agents/sessions/${session.id}`,
);
```

*Session fields.* The session call passes `agent` and `environment_id` and nothing else, since those two are the only required fields. `environmentId` is the ID string of the environment.

*The printed link.* While iterating locally, it is quicker to click through to the Console's session UI than to parse the event stream in a terminal, so the URL is logged immediately after creation. The page shows tool calls and messages as they stream.

*Reviewer attention: the `workspace` variable.* It comes from our config file, next to the API key. The create response has no workspace field, so the script cannot read the value from `session`. Setting it to `default` is correct only when the API key belongs to the organization's Default workspace. Anyone with a key from another workspace should copy that workspace's ID from the Console URL bar. A `default` link to a session in a different workspace opens a "Session not found" page, whose **Search workspaces** button locates the session but does not redirect automatically.